**`quota_auto_resume_fired` (Claude Code `Notification` hook matcher)**

`quota_auto_resume_fired` fires when Claude Code continues your task after a claude.ai usage limit paused it. The continuation can happen at the reset. It can also happen earlier, when something you do in Claude Code during the wait makes usage available again, such as adding usage credits, upgrading your plan or switching models; a model-setting exception applies. Use it as the `matcher` of a `Notification` hook, a shell command run on notifications. It requires Claude Code v2.1.234 or later.